**`activation_code` and `activation_codes` in the Zoom Phone API**

The Zoom Phone API has two nearly identical paths for common area activation codes, and they differ by one letter. The singular path, `activation_code`, takes a POST and generates activation codes for common areas. The plural path, `activation_codes`, takes a GET and lists activation codes. The Phone reference in the partner-built Zoom plugin of Anthropic's knowledge-work-plugins repository gives the operation IDs shown here:

```
POST /phone/common_areas/activation_code    Generateactivationcodesforcommonareas
GET  /phone/common_areas/activation_codes   listActivationCodes
```